A backend developer adds an edit feature to her Zoom Phone alerts tool. She guesses the permission by using the word she has seen on other Zoom edit calls, such as `webinar:update:survey`, then searches for it and finds no match.

The action word is different here. According to the granular-scopes reference in the Zoom plugin of Anthropic's knowledge-work-plugins repository, which maps Zoom API endpoints to granular OAuth scopes (their permission strings), updating a Zoom Phone alert setting uses `patch` rather than `update`. The Update an alert setting endpoint lists two scopes:

```
phone:patch:alert_setting:admin
phone:patch:alert_setting:master
```

The word `patch` doesn't apply to every Zoom Phone edit. The same reference lists `phone:update:auto_receptionist:admin` for Update an auto receptionist. For alert settings she uses one of the two `patch` strings, with the `:admin` or `:master` suffix.